# Japanese Consumption Tax on Anthropic Services

Japan's consumption tax, abbreviated JCT, applies to the services that Anthropic provides to Japanese customers. Effective April 1, 2026, Anthropic levies JCT at a rate of 10%, in accordance with Japanese consumption tax law. The tax is a separate charge on those services.

## The legal basis

The obligation comes from Japan's Consumption Tax Act. Under that law, digital service providers based overseas are required to tax their Japanese customers. Anthropic adds JCT in order to comply with this legal requirement.

## Scope and timing

Two rules define where the tax appears. The first concerns prices: the 10% is added to all plan prices for Japanese customers. The second concerns invoices: consumption tax is applied to every invoice from April 1, 2026 onwards. A Japanese customer on any Anthropic plan should therefore expect the plan price plus 10% on invoices from that date.

## Registration as a qualified invoice issuer

As part of its compliance, Anthropic has completed registration in Japan as a qualified invoice issuing business. The registration matters most to companies, because it allows corporate customers to claim input tax credits, meaning credits for the consumption tax that a business pays on what it buys. The qualified invoices that Anthropic issues are what a corporate customer subject to consumption tax uses to receive those credits.